**Answering a call the server doesn't implement**

A tester at a logistics company points a new client at the team's Model Context Protocol (MCP) server and calls an operation the server never implemented. The server replies with HTTP 200 and an empty result, and the client carries on as though it succeeded.

That reply breaks the rule in SEP-2575 ("Make MCP Stateless", created 2025-06-18). When a client calls an RPC that the server does not support, the server MUST return a `Method not found` JSON-RPC error with code `-32601`. Over HTTP, the response status code MUST be `404 Not Found`. The case matters because clients may skip `server/discover`, the RPC that advertises a server's capabilities, and call any method directly.

The tester files a bug asking for `-32601` with a 404. SEP-2575 is a Final proposal preserved as a historical record, so the fix should be checked against the current MCP specification.